modelcontextprotocol/servers is a GitHub repository, located at https://github.com/modelcontextprotocol/servers, where developers can find hundreds more MCP servers than the examples in Anthropic's remote MCP servers documentation. MCP servers provide services and tools through the MCP protocol, and Claude connects to remote ones with the Anthropic MCP connector API. Users should connect only to remote servers they trust, reviewing security practices and terms first.